**Apple App Store subscriptions in a Claude Enterprise domain claim**

An Apple App Store subscription to Claude Pro, Max, or Ultra is one that Anthropic can't cancel or refund directly when an Enterprise domain claim closes the personal account. The subscriber has to cancel through Apple ID settings:

1. Open the Settings app on the iPhone or iPad.
2. Tap your name at the top, then tap "Subscriptions."
3. Find the Claude subscription and tap "Cancel Subscription."

Without this step, Apple keeps charging even though the account is closed.